An online furniture shop has an inventory service written in Go and a storefront admin panel written in PHP. Both can edit the shop's restocking agent, and both need a button that removes all of its arrangements for passing work to other agents. The two developers are unsure how to send an explicit null from their languages.

In Claude Managed Agents (beta), those arrangements live in the agent's `multiagent` block, which an update clears by sending `"multiagent": null`. Skipping the field doesn't work, since omitted fields are preserved. The Go SDK expresses the null in the update parameters like this:

```go
Multiagent: param.NullStruct[anthropic.BetaManagedAgentsMultiagentParamsUnion]()
```

The PHP SDK passes it through the request options as an extra body parameter:

```php
requestOptions: ['extraBodyParams' => ['multiagent' => null]]
```

Either form clears the whole block on the restocking agent.